50K tokens is the lowest threshold at which the Claude API's native compaction can be set to fire. Compaction summarizes a long conversation and lets the agent continue from the summary. With the native version, client code does not have to watch the token count and decide when to summarize, because the API starts compaction automatically when context reaches the threshold. A higher value lets more context accumulate first; a Claude Cookbook example published March 20, 2026 used 180,000 tokens. This automatic trigger with its 50K floor belongs to the `compact_20260112` context edit, under the beta `compact-2026-01-12`.